**Our marketing group's shared budget in Claude Enterprise is almost gone. What happens at zero, and will anyone get a warning first?**

Billing admins are emailed as the pooled group budget (the single monthly amount the group shares) is consumed, with alerts at 50%, 75%, 95%, and 100% of the pool. Once the pool is empty, usage pauses for group members who have no other pooled budget left to draw on. They stay paused until an admin raises the pool or it resets the next month. A member who also belongs to another pooled group with funds remaining can keep working, provided their own monthly limit hasn't run out.